**Q: The CDK stack in anthropics/riv2025-long-horizon-coding-agent-demo creates the Anthropic API key secret, so I take it the key is already filled in after `cdk deploy`?**

It isn't. The stack creates the secret in AWS Secrets Manager, but you must set its value manually after deployment. The infrastructure README of this archived demo makes it the first post-deployment step. Take the secret's ARN from the stack output named AnthropicApiKeySecretArn, then store your key with the AWS CLI:

```bash
aws secretsmanager put-secret-value \
  --secret-id <AnthropicApiKeySecretArn> \
  --secret-string "your-api-key-here"
```

Replace `<AnthropicApiKeySecretArn>` with the ARN that CDK printed and `your-api-key-here` with your actual Anthropic API key. Building and pushing the Docker image comes after this step.